# Decision guide: global instructions, folder instructions, or a plugin in Claude Cowork

Claude Cowork, available on paid plans (Pro, Max, Ultra, Team, and Enterprise), offers three ways to shape how Claude works. They differ mainly in reach.

| Your need | Use | Where it applies |
| --- | --- | --- |
| A standing preference | Global instructions | Every Cowork session; every conversation in the new Claude experience |
| Context for one project | Folder instructions | When you select a local folder on desktop |
| Customization for a role, team, or company | Plugin | Chat, Claude Code, and Cowork |

**Choose global instructions** for your preferred tone, your output format, or background on your role. Open **Settings > Cowork**, click "Edit" next to **Global instructions**, type the text, and click "Save."

The location changes if you have the new Claude experience, which combines chat and Cowork. You have it if the message box no longer shows "Chat" and "Cowork" options. Global instructions are then part of **Instructions for Claude** under **Settings > Your Claude**, or **Settings > Account** in the older Settings layout. Because they reach every conversation there, write them with quick chats in mind as well as long tasks.

**Choose folder instructions** when the context belongs to one project's files. They take effect on desktop with a local folder selected, and Claude can update them on its own during a session.

**Choose a plugin** when written preferences aren't enough. Each plugin is a single package that bundles skills, connectors, and sub-agents. Adding one saves it to your account, which is why it works outside Cowork too.